**Two date calculations that need not wait on each other**

Adding 50 days to March 12th, 2025 requires nothing from the result of adding 100 days to the same date, and the reverse is also true. If a user asks Claude with Amazon Bedrock for both, Claude could in theory return two separate `add_duration` tool requests, called tool use parts, within a single message. Not every Claude version reliably does so. Calls with this independence from one another are described as completely parallelizable.